**Which continue errors need no handler of your own?**

Message threads, a beta feature of Claude's Messages API, store a conversation only briefly, so a continue request (new messages only) can fail. A developer writing raw requests answers a 404 `thread_not_found` by uploading everything again in a create request. With the SDK thread helper, three codes get that treatment automatically: `thread_not_found`, `thread_already_continued`, and `thread_continue_in_flight`. After any of them, the helper makes one new create request holding the whole conversation. This step is called a replay.